**Which PingOne field should feed the email claim in the Claude SAML app?**

Use Email Address. In the Attribute Mappings of the PingOne SAML application you created for Claude, map `email` to the PingOne Email Address attribute. This mapping is part of the SAML configuration for Claude Team plans, Enterprise plans, and Console organizations. Keep the choice in mind if you also turn on SCIM provisioning, which is available on Enterprise plans and eligible Console organizations only. There, `emails[primary].value` has to map to that same Email Address attribute, because it is critical that SAML and SCIM draw on identical attribute sources.